The IAM permission `aiplatform.endpoints.predict` is required of any identity that calls Claude Models on Google Cloud (Google managed). The identity gets it by holding an IAM role that contains the permission. Agent Platform User, whose role ID is `roles/aiplatform.user`, is one such role. The role is only part of the setup, since Google Cloud credentials for the same identity are needed as well. Google Cloud's "Enable partner models" documentation has the details.